A school administrator building a Claude capability for newsletters wrote a careful section halfway down her instructions listing the situations where it applies. A friend reviewing the file says the section is in the wrong place.

The friend is right, according to the skill-creator skill in Anthropic's financial-services repository. A skill's SKILL.md file has two parts: YAML frontmatter at the top, holding `name` and `description`, and a Markdown body of instructions. The guide says to include all "when to use" information in the `description`, not in the body. The reason is the loading order. The body is only loaded after the skill triggers, so "When to Use This Skill" sections in the body are not helpful to Claude. The administrator should move her list of situations into the frontmatter `description` and keep the body for instructions.